**Runbook check: "answer every Safety Notice by emailing our account team." Correct?**

Only for one kind. A Safety Notice is a message from Anthropic, delivered through Claude Platform's Safety Cases API (beta, part of the Compliance API), and the way to answer depends on its `kind.type`.

* `question`: your line is right. You answer by contacting your Anthropic account team.
* `response_requested`: this is a request to respond, and the answer is a response to the Safety Case itself. The notice's `case_ids` field names the Safety Case.

Split the runbook step in two so that whoever is on duty checks `kind.type` first and then picks the matching route.